**My department already has a written negotiation playbook. Will the commercial-legal plugin make me retype all of it?**

It shouldn't. Before asking any playbook questions, the cold-start-interview skill of the commercial-legal plugin in Anthropic's claude-for-legal repository asks whether you have a negotiation playbook, contract standards document or fallback positions memo. It prefers one set at the team or department level, uses that as the baseline, and asks about your personal overrides separately. You can paste it or link it. The skill then has Claude read it, extract positions for each playbook category, note what is missing or ambiguous, and ask only about those gaps. A playbook covering both sales and purchasing is split into the two subsections at write time.